**I'm new to the TypeScript Agent SDK. When Claude adds one item to its task list, what information does it have to give, and what comes back?**

The tool for that is `TaskCreate`. It creates a single task per call and returns the ID assigned to that task. Two strings are mandatory, `subject` and `description`, while `activeForm` (a string) and `metadata` (an object with string keys and values of any type) can be left out:

```typescript
type TaskCreateInput = {
  subject: string;
  description: string;
  activeForm?: string;
  metadata?: Record<string, unknown>;
};
```

From SDK v0.3.268, `TaskCreate` is available by default only on Claude Opus 4.7, Claude Sonnet 4.6, Claude Haiku 4.5 and earlier models; others must opt in. Setting `CLAUDE_CODE_ENABLE_TASKS=0` replaces the Task tools with `TodoWrite`.